A logistics company is building an assistant that reconciles shipping manifests, and its platform team wants to operate the agent servers itself, using the Kubernetes cluster that it already runs. An engineer on the team looks for the way to get started and isn't sure whom to ask.

The fit is self-hosted Claude Managed Agents, which has setups for Kubernetes and Docker Compose. To get it, the company contacts its Anthropic account team and requests access. That request is the first step, ahead of any work on the cluster.

The engineer may also already belong to a Claude Console organization that has access. In that case, the engineer signs in to the Claude Console at https://platform.claude.com and switches to that organization.